**Letting Claude POST to a Google host with no credential attached**

To permit `POST` on a Google host in Claude Tag, the admin must change a new allowed domain entry from its initial **Read-only** state. Under **Advanced**, before **Add** is clicked, **Methods** is set to **Custom** with `POST` plus any other needed methods. A shared host like `storage.googleapis.com` also gets path prefixes such as `^/example-bucket/` in **Path patterns (optional)**. Those limits hold even if the channel's environment already allows the host. Where a shared host's paths don't name the organization's own bucket or project, patterns can't keep data out of other Google customers' projects.